**If a client sends my MCP server a made-up log level like "verbose", I figured I'd ignore it and carry on. Fine?**

The specification recommends otherwise. When the `io.modelcontextprotocol/logLevel` value in a request's `_meta` is not a recognized log level, a Model Context Protocol (MCP) server SHOULD reject that request with the standard JSON-RPC error `-32602` (Invalid params). The recognized levels are `debug`, `info`, `notice`, `warning`, `error`, `critical`, `alert` and `emergency`, so "verbose" does not qualify. Internal errors use a different code, `-32603` (Internal error). These rules come from protocol version `2026-07-28`, where Logging is deprecated and existing servers SHOULD migrate to `stderr` (stdio transports) or OpenTelemetry.